Four products at a fitness company share one conversation library, and that library tidies up old turns before each call to the Claude API. The engineer who owns it needs to know which products are at risk of losing Claude's earlier reasoning.

The answer depends on whether a product's model has preserved thinking, the check that a replayed `thinking` block still matches the conversation that produced it. These models have it:

- Claude Fable 5.2 and Claude Fable 5.1
- Claude Mythos 5.2 and Claude Mythos 5.1
- Opus 5.5 and later
- Sonnet 5.5 and later
- Claude Haiku 5.5

If the meal logger runs on Claude Haiku 5.5 and the training planner on Opus 5.5, both are covered. For any product on a listed model, the library should keep history append-only: new content goes at the end, and nothing already sent is changed.